# How to check a branch, pull request, or commit with the Claude Security plugin

The Claude Security plugin for Claude Code can run a *change scan*, which looks for vulnerabilities in a set of changes instead of the whole repository. Change scans require Git and don't support other version control systems.

**1. Settle your working tree.** Commit the edits you want examined, then set everything else aside from your shell:

```bash
git stash -u
```

If you need uncommitted work examined as it stands, run a full scan instead, because a full scan reads the working tree.

**2. Check out the target.** For your current branch there is nothing to do: when it has commits that its base lacks, the `/claude-security` menu offers to scan just that diff so you can check it before merging. One of your open pull requests, or a single commit, must be checked out in your shell before you ask for the scan.

| Target | In your shell | At the Claude Code prompt |
|---|---|---|
| Pull request on branch `feature-auth` | `git checkout feature-auth` | `/claude-security scan my branch` |
| Commit `abc1234` | `git checkout abc1234` | `/claude-security scan commit abc1234` |

**3. Pick a depth.** Scan effort controls how deep a scan goes, and you state it inside the request:

```text
/claude-security scan my branch at high
```

The same wording works for part of a codebase, as in `/claude-security scan my public API code at high`.

**4. Go further if the change warrants it.** Put a flag in place of the scan effort:

```text
/claude-security scan my branch --change-scan-effort high
```

This assigns more agents to read the change than `high` scan effort does. Expect a longer run at several times the cost, and a report that also includes vulnerabilities that predate your change.